**How many tokens does a billion posts turn into?**

*I'd like to redo Anthropic's Claude content moderation cost estimate with my own numbers. What assumptions does it use?*

The estimate models a social media platform with these inputs:

- 1 billion posts per month
- 100 characters per post, giving 100B characters in total
- 1 token per 3.5 characters, giving about 28.6B input tokens
- 3% of messages flagged
- 50 output tokens for each flagged message

Three percent of 1 billion is 30 million flagged messages, and 50 tokens apiece brings output to 1.5B tokens. Expressed in MTok (millions of tokens), that is 28,600 MTok of input and 1,500 MTok of output. Substitute your own post count, post length and flag rate, then multiply by the model's per-MTok prices.